**Q: Nervous about this one: if I delete the CloudFormation stack for our EFS bucket, do I lose the bucket too? And can I redeploy to undo it?**

**A:** Deleting the stack keeps your bucket and its key, but redeploying doesn't undo it. For an Enterprise Frontier Safeguards (EFS, beta) Amazon S3 bucket, deleting the stack is how CloudFormation users remove Anthropic's access. The stack's name is in your deploy command: `anthropic-storage-<RoleDigest>`, or `anthropic-storage-<organization ID>` for a setup with fixed role names.

Deploying the template again doesn't restore Anthropic's access, so contact your Anthropic account team before selecting that bucket for a workspace again. Delete the stack only after the storage destination's delete finishes or your account team tells you to.